**`predefined_agents` is overwritten when it is sent**

`predefined_agents`, when included in a `multiagent_20261001` update, takes the place of the stored list. The list names the agents that a Claude Managed Agents (beta) agent can hand work to, and it exists under both `subagents` and `workflows`. An update of this type applied to a stored block of the same type is otherwise a merge, in which omitted settings keep their values. The merge does not combine list entries, so the stored list ends up holding exactly the entries that the request sent.